**Q: What's the strongest way to keep customer A's uploads away from customer B's in the Claude Files API, and does it scale?**

Give every tenant a separate workspace. For the Files API, the workspace is the isolation boundary: any API key with access to a workspace can access every file in it, so a workspace per tenant gives each tenant's data hard isolation from all the others. Access each one with keys scoped to it.

On scale, an organization can have up to 1,000 workspaces by default, and your account team is the contact if you need more.

One caution: on Claude Platform on AWS and Claude Models on Google Cloud (Anthropic managed), cloud IAM controls workspace access. On Google Cloud, workspaces within one project don't limit who can read, use or manage their resources.